"Newer must be cheaper" is the assumption behind a ticket at a company that builds an automated bug-fixing bot on Claude Fable 5.1. The ticket proposes moving to Claude Fable 5.2 and books the savings in advance.

Anthropic's published results do not support booking them unmeasured. On a coding benchmark, Claude Fable 5.2 at its default effort cost more per solved task than Claude Fable 5.1. On one research benchmark, Claude Fable 5.2 cost less per task but scored lower. An upgrade on the Claude API can save money, but the direction depends on the workload.

The team should run both models on its own bug-fixing tasks and read pass rate and cost per solved task together. Lower effort settings on Claude Fable 5.2 belong in the comparison, because a new model at reduced effort was often the cheapest upgrade in the published runs.